**First step for OpenTelemetry monitoring of Claude Code**

Collecting metrics and logs from Claude Code through OpenTelemetry starts with turning data collection on, and that step comes before any OTel exporter configuration. The prerequisite is the environment variable `CLAUDE_CODE_ENABLE_TELEMETRY` with the value `1`. Three places count: the shell, user settings, and managed settings. A value in project or local settings is ignored. This example uses `~/.claude/settings.json`:

```json
{
  "env": {
    "CLAUDE_CODE_ENABLE_TELEMETRY": "1"
  }
}
```